A supply chain planner needs prices on a casting and has two concerns. She wants to know which shops she may actually ask, and she remembers a past round in which one shop never replied and was quietly dropped.

The `supplier-quote-request` skill in Claude for Manufacturing covers both. Candidates come from the plant's approved supplier list, which is organized by commodity. Claude is told to "flag unapproved and single-source loudly", so a shop that isn't on the list, or a single-source situation, is called out to her.

Once the buyer has sent the requests, the skill tracks responses against the due date. For a supplier that has gone quiet, Claude writes a chase draft, a follow-up email for the buyer to send. The instruction is to "never close on silence."